**How to re-authenticate the Sentry triage agent**

These steps apply to the Sentry triage quickstart for Claude Managed Agents, found at `managed-agents/sentry` in anthropics/claude-quickstarts. Its Sentry credential sits in an Anthropic vault. Follow them after a run has failed with `mcp_authentication_failed_error`, or a registered webhook has received `vault_credential.refresh_failed`, because the refresh token exchange stopped working. The causes are a grant revoked in Sentry, a lapsed upstream Sentry session, or a rejected refresh token.

1. Open `claude-lock.json` and read the vault ID under `./vaults/sentry-triage.yaml`. That YAML file is one of three definitions that the quickstart passes to `ant apply`; the others are `agents/sentry-triage.md` and `environments/sentry-triage.yaml`.
2. List the vault's credentials to find the credential ID, archive the credential, and run setup again:

```bash
ant beta:vaults:credentials list --vault-id <vault-id>
ant beta:vaults:credentials archive --vault-id <vault-id> --credential-id <credential-id>
./agents/setup.sh
```

3. Approve the authorization in the browser. It opens because `setup.sh` creates an OAuth credential only when the vault has none, and after the archive step the vault lists no active credential for the MCP URL. The same script records the slugs, runs `ant apply` and, on a re-run, syncs the deployment.

A credential's health can be checked at any time, before or after these steps:

```bash
ant beta:vaults:credentials mcp-oauth-validate \
  --vault-id <vault-id> --credential-id <credential-id>
```

The status comes back as `valid`, `invalid` or `unknown`, together with the refresh or MCP step that is failing.